**How to get started with the Claude for Nonprofits plugin**

The Claude for Nonprofits plugin bundles skills and connectors for nonprofit teams that work with Claude. One of its purposes is to help a team set up Claude with its own organization's context and policies. The order in which a team begins matters, because the plugin's skills depend on one early piece of work.

1. **Check the plan.** The plugin is installed automatically for nonprofits on the Team plan or the Enterprise plan. A nonprofit on either plan receives it without installing it by hand, and the plugin adds nothing to what the organization pays.

2. **Ask Claude for an information map.** The Claude changelog recommends that the first request be for Claude to map where the organization keeps its information. A staff member could write, for example, "Map where our organization keeps its information."

3. **Move on to the other skills.** Once the map exists, the team can turn to the rest of the plugin. The reason for this sequence is that the other skills build on the map, which makes it the foundation for the work that follows.

In summary, an eligible nonprofit on Team or Enterprise has the plugin installed for it at no additional cost, begins by having Claude map its information, and uses the plugin to set Claude up with the context and policies of the organization.